A webcomic studio scripts each chapter in one long-running agent session. Its listener replays past events with a "finished" flag that can only switch on, so chapter one's ending stops the work on chapter nine.

The flag has to switch back. In the TypeScript reference custom tool loop for Claude Managed Agents, `done` marks a finished turn, and three events that signal new activity reset it:

```typescript
case "session.status_running":
case "user.message":
case "user.define_outcome":
  done = false;
  break;
case "session.status_terminated":
case "session.deleted":
  calls.clear();
  break;
```

The loop checks `done` only after the full history has been replayed, so an earlier completed turn followed by a new `user.message` leaves it false and the loop keeps listening. The other two cases deal with a session that has ended. `session.status_terminated` and `session.deleted` empty `calls`, the map of pending tool calls, so no step remains for them.